After your code catches an exception from a tool that Claude asked it to run, Claude needs to learn which call broke and why. On the Claude API, copy the `id` from Claude's `tool_use` block into `tool_use_id`, write the error text into `content`, and mark the failure with `is_error`. Together these fields form a `tool_result` block, which you send inside a `user` message:

```json
{
  "type": "tool_result",
  "tool_use_id": "toolu_01A09q90qw90lq917835lq9",
  "content": "ConnectionError: the weather service API is not available (HTTP 500)",
  "is_error": true
}
```